One step in his mentoring program keeps bothering Kwame: he isn't convinced that more hours with a mentor make a teenager feel more attached to school. Claude has already drawn the program's theory of change in chat, a chain of boxes whose arrows stand for causal links, and he wants to dig into that single connection.

He has two routes. He can click the arrow, or he can ask Claude to focus on the link:

```
Focus on the link between contact hours and stronger school connection. What would have to be true for that to hold, and what would the early warning signs be if it isn't?
```

Claude expands on what lies underneath by naming the assumption, the things that typically break it, and the early signal that would tell Kwame whether it is holding.